Ingrid, a freelance developer juggling four client codebases, has a feeling that her Claude Code sessions keep going sideways in the same ways. She started a spreadsheet of bad moments and abandoned it within a week.

The `/insights` command in Claude Code does this review for her. It generates an HTML report analyzing her recent sessions on this machine:

```
/insights
```

The report covers which projects she works in, how she uses Claude Code, where things go wrong and which features to try. That matches what her spreadsheet was meant to show, with suggestions added.

Two limits apply. The analysis covers recent sessions on the machine where she runs it, so she should run it on the computer she does her client work on. The command is also not available in cloud sessions.